**Timeline: SDK and MCP integration changes in Claude Code, 1.0.86 to 2.0.5**

This timeline follows the Claude Code releases that affected developers who used the SDK or connected MCP servers, one of the ways of extending Claude Code.

- **1.0.86.** All SDK messages received UUID support. The `--replay-user-messages` flag appeared, replaying user messages back to stdout.
- **1.0.94.** SDK developers could supply custom tools as callbacks.
- **1.0.109.** Partial message streaming became available through the `--include-partial-messages` CLI flag.
- **1.0.110.** OAuth tokens for MCP began to refresh proactively, before they expired.
- **1.0.119.** MCP servers gained dynamic headers by way of the `headersHelper` configuration.
- **2.0.0.** The Claude Code SDK took a new name, the Claude Agent SDK. The `--agents` flag was added so that subagents could be added dynamically. The `claude config` command was removed, or "unshipped" in the wording of the release notes. For interactive users, Tab started toggling thinking, and the state carried over between sessions.
- **2.0.5.** The SDK gained `SDKUserMessageReplay.isReplay`, whose stated purpose is to prevent duplicate messages.

Three CLI flags came out of this period, and each does a different job: `--replay-user-messages` concerns user messages sent back to stdout, `--include-partial-messages` concerns streaming, and `--agents` concerns subagents. The name change divides the timeline in two. The SDK entries for 1.0.86, 1.0.94 and 1.0.109 predate the Claude Agent SDK name, while the 2.0.5 entry follows it.